A solo attorney who built a contract review checklist is ready to donate it to Claude for Legal, but asks whether others may alter it and whether she could withdraw permission later. Section 2, Grant of Copyright License, of the project's Individual Contributor License Agreement v2.2 answers both questions. Subject to the agreement's terms, she grants Anthropic, PBC and recipients of software it distributes a perpetual, worldwide, non-exclusive, no-charge, royalty-free, irrevocable copyright license. The license lets them reproduce, prepare derivative works of, publicly display, publicly perform, sublicense, and distribute her Contributions and such derivative works. Adapting the checklist is therefore permitted, and because the grant is perpetual and irrevocable she cannot take it back. It is also non-exclusive.